**Pinned SDK, planning to adopt async tools**

*Our Claude SDK version has been pinned for a while. We're about to add the `wait_20261101` tool. Does the version matter, given there's no beta header?*

It does. Async tools on the Messages API need no beta header of their own, but typed support comes with the SDK. The latest version has the types for the `status` field of a `tool_result` block and for the wait tool entry:

```json
{ "type": "wait_20261101", "name": "wait" }
```

Use that latest version for an application with async tools. A coding assistant that finds the installed SDK lacking these types should ask you before upgrading it. The SDK's tool runner doesn't support async tools, so you write the loop yourself. The model must be Claude Opus 4.8 or newer.